OpenTelemetry for Claude records three broad kinds of activity: Messages API requests, tool uses, and Managed Agents sessions. The Claude API and the Anthropic SDK produce the traces. Developers put them to three uses. They debug requests that failed or were slow, they track token spend and latency, and they build evals (evaluations) from real traffic. The traces are viewed in the observability platform that a team already has.